Why does the agent request come first and the credentials second? A Claude Managed Agents (beta, `managed-agents-2026-04-01`) session needs an agent that already exists, and credentials are attached by the session. So you begin with `POST /v1/agents`, giving it `mcp_servers` and an `mcp_toolset` entry but no auth. You then pass the returned agent ID to `POST /v1/sessions` with the credential vault in `vault_ids`. Together these two requests make up MCP server integration.

Fields on the agent:

```json
"mcp_servers": [
  { "type": "url", "name": "my-tools", "url": "https://my-mcp-server.example.com/sse" }
],
"tools": [{ "type": "mcp_toolset", "mcp_server_name": "my-tools" }]
```

Fields on the session:

```json
"agent": "agent_abc123",
"vault_ids": ["vlt_abc123"]
```